**Troubleshooting: a streamed reply never leaves the "in progress" state (Claude Agent SDK)**

*Symptom.* Your app uses the Claude Agent SDK with partial message streaming turned on (`include_partial_messages=True` in Python, `includePartialMessages: true` in TypeScript) and draws Claude's reply from the raw stream events. The turn has ended, yet the reply is still displayed as if more text were coming.

*Likely cause.* The stream was cut off in the middle of a message, and your SDK bundles an older Claude Code. Before Claude Code v2.1.290, a cut stream could finish the turn without sending `message_stop`, the event that closes a message. A renderer that waited for that event could keep the reply marked as in progress.

*What cuts a stream.* Causes include a turn that was interrupted, a connection that dropped, and a fallback from streaming to a non-streaming request.

*Fix.* Update the SDK. These releases and later ones bundle Claude Code v2.1.290 or newer:

| Agent SDK | First version |
|---|---|
| TypeScript | v0.3.290 |
| Python | v0.2.164 |

*After the update.* From Claude Code v2.1.290, a message that is cut off midway still gets its `message_stop` before the turn ends. Two other events carry no such promise: `content_block_stop`, which closes one content block, and `message_delta` can both be absent ahead of that `message_stop`. If your code clears the in-progress indicator on either of those two events, move that step to `message_stop`, because a cut message may not deliver them even on a current SDK.